**Q: I found `bin/publish-npm` in the anthropic-sdk-typescript repo and I have an `NPM_TOKEN` set in my environment. So I can just run it from my laptop to release, yes?**

No. The CONTRIBUTING.md of the Anthropic SDK for TypeScript is explicit: "Don't publish from your own machine." The `bin/publish-npm` script is only for the `Create releases` GitHub workflow, and the guide says this holds even with an `NPM_TOKEN` set in the environment. Having the token doesn't change the rule. When a manual release is needed, run the `Create releases` action on GitHub with the path of the package to publish, such as `.` or `packages/vertex-sdk`. That action requires an organization or repository secret.